**How many extra output tokens should I budget for if Claude Fable 5.2's earlier thinking gets dropped?**

No fixed number applies, because the increase depends on how often your harness edits earlier turns. The beta `"drop_block"` value of `thinking.block_binding.prefix_mismatch_behavior` (header `thinking-binding-controls-2026-08-01`) makes the Messages API discard thinking blocks that such an edit invalidated. Anthropic tested the extreme, with earlier thinking dropped on every turn: Claude Fable 5.2 did its thinking again and used more output tokens. Treat that as the worst case. For a real estimate, run your own tasks with the setting on and compare output token counts before relying on it.